At month's end, a bookkeeper has a cover letter and an invoice saved as two PDFs, and the client wants one attachment. He is comfortable in a terminal and would rather not write a script. Anthropic's pdf skill, the guide for Claude at `skills/pdf/SKILL.md` in the anthropics/skills GitHub repository, has a Quick Reference table that matches tasks to tools. For "Command line merge", the best tool it names is qpdf.

```bash
qpdf --empty --pages file1.pdf file2.pdf -- merged.pdf
```

The command begins with `--empty`, lists the files to combine after `--pages`, follows the list with `--`, and ends with the output name. The bookkeeper substitutes his letter for `file1.pdf` and his invoice for `file2.pdf`, and gets both in `merged.pdf`. For merging from Python, the same table names pypdf instead.